Samir manages a four-person mobile app team. His developers want to call on a helper by hand for one job at a time: reviewing code, producing tests, writing documentation or cleaning up old code. He asks how to divide the agents in the team's Claude Code plugin so that their duties don't blur together.

Role-based organization is the match, as described in the component-patterns reference of the plugin-structure skill in Anthropic's plugin-dev plugin. Agents are organized by their primary role, with one file each in `agents/`:

```
agents/
├── code-reviewer.md        # Reviews code
├── test-generator.md       # Generates tests
├── documentation-writer.md # Writes docs
└── refactorer.md          # Refactors code
```

The reference suggests this pattern when agents have distinct, non-overlapping roles, when users invoke agents manually, and when agent responsibilities are clear. Samir's four jobs correspond to the four example files, and his team plans manual invocation.